# Before and after: tightening a TypeScript two-toolset runner

This refactor concerns the beta browser and computer toolsets in Anthropic's TypeScript SDK. `MyBrowser` and `MyDesktop` are our driver classes, `urlPolicy` and `confirm` are our checks, and `client` is the SDK client.

**Before.** The script closed both instances on its last line, so an exception in the loop skipped the cleanup. It also never asked for eager tool execution.

**After.**

```typescript
const browser = new MyBrowser(backend, { urlPolicy });
const desktop = new MyDesktop(display, { confirm });
try {
  const runner = client.beta.messages.toolRunner({
    model: "claude-opus-5-6",
    max_tokens: 1024,
    tools: [browser, desktop],
    messages: [
      { role: "user", content: "Copy the heading on example.com into the open text editor." }
    ],
    stream: true,
    runToolsEagerly: true
  });
  for await (const stream of runner) {
    console.log(await stream.finalMessage());
  }
} finally {
  await Promise.all([browser.close(), desktop.close()]);
}
```

**What changed**

- Both `close()` calls moved into `finally` and are awaited together. Python code gets its cleanup differently, by opening both instances in one `with (...)` block.
- `runToolsEagerly: true` lets a call start before the response ends. Python spells it `run_tools_eagerly=True` on `client.beta.messages.tool_runner`, and reads messages with `stream.get_final_message()`.

**What we didn't need to add**

There is no dispatch code. Every call arrives labeled with a `toolset_name` of `browser` or `computer`, and the tool runner forwards it to the matching instance.

**Left for a follow-up**

We plan to put `cache_control` on a toolset's `tools` entry. That goes through the `toolConfigs` constructor option (`tool_configs` in Python), which both classes take. The similarly named `configs` can't carry it, because it only selects the enabled members.